**session.status_idle and session.status_terminated**

`session.status_idle` and `session.status_terminated` are the two event types that should end a loop over a Claude Managed Agents (beta) event stream. Break on `session.status_idle` whatever the idle reason is, so that an unexpected `stop_reason` such as `requires_action` cannot hang the loop. Give `session.status_terminated` its own exit as well. In Python:

```python
with client.beta.sessions.events.stream(session_id) as stream:
    # send the user.message event here
    for event in stream:
        if event.type == "session.status_idle":
            break
        elif event.type == "session.status_terminated":
            break
```